**Q: How do I give a Claude Managed Agents agent an MCP server? Is one config entry enough?**

It takes two entries on the agent, the versioned config that holds the model, system prompt and tools. First, list the server in `mcp_servers` with `type` set to `"url"`, a `name` and a `url`:

```json
"mcp_servers": [
  {"type": "url", "name": "tickets", "url": "https://mcp.example.com/mcp"}
]
```

Second, add a `mcp_toolset` tool entry whose `mcp_server_name` refers to that server, here `tickets`. The pairing is required in both directions: every declared server needs a toolset entry, and every toolset entry needs a declared server. A Claude Managed Agents agent can have at most 20 MCP servers.